Someone reading the session, agent, and environment IDs on Claude API model calls from your self-hosted Claude Managed Agents server finds no names and no content in them. The IDs do encode one thing, the time at which your server created each of them. They travel in the `anthropic-managed-agents-*` headers, and those headers go to a proxy or gateway whenever one is named in `ANTHROPIC_BASE_URL`.